A request to register, activate, or attach a customer-owned bucket may still be refused just after Anthropic approves it, because new approvals take a short while to reach the Admin API. Sending it again is the first response, and repeated refusals go to your Anthropic account team. If you have no approval yet for this Enterprise Frontier Safeguards (EFS) beta capability, called External Storage in the API, that team is who you ask, after confirming that an Organization Admin accepted the EFS and Enterprise Data Controls terms. The `error.details.error_code` in these cases is `grant_required`.